# Code review: a TypeScript message loop for the Claude Agent SDK

The submitted code uses `@anthropic-ai/claude-agent-sdk` to print Claude's text and then the final result.

```typescript
for await (const message of query({ prompt: "Summarize this project" })) {
  if (message.type === "assistant") {
    for (const block of message.content) {
      if (block.type === "text") console.log(block.text);
    }
  }
  if (message.type === "result") {
    if (message.subtype === "success") console.log(message.result);
    break;
  }
}
```

**What is correct.** The TypeScript SDK distinguishes messages by the `type` string, so the comparisons with `"assistant"` and `"result"` are right. Content blocks work the same way: `"text"` blocks expose `block.text`, and `"tool_use"` blocks expose `block.name`.

**Wrong path to the content.** In TypeScript, `AssistantMessage` and `UserMessage` wrap the raw API message in a `.message` field. The blocks live at `message.message.content`, not `message.content`.

**A `"success"` subtype is trusted too far.** A result with that subtype can have `is_error` set to true, and `message.result` then holds error text. Three outcomes need separate branches.

**The `break` comes too early.** A few trailing system events, `prompt_suggestion` among them, can follow the result message. The loop should run until the stream completes.

The revision also adds `try`/`catch`, since a single-shot `query()` throws after yielding an error result.

```typescript
import { query } from "@anthropic-ai/claude-agent-sdk";

try {
  for await (const message of query({ prompt: "Summarize this project" })) {
    if (message.type === "assistant") {
      for (const block of message.message.content) {
        if (block.type === "text") console.log(block.text);
      }
    }
    if (message.type === "result") {
      if (message.subtype === "success" && message.is_error) {
        console.log(`Error: ${message.result}`);
      } else if (message.subtype === "success") {
        console.log(message.result);
      } else {
        console.log(`Stopped: ${message.subtype}`);
      }
    }
  }
} catch (error) {
  console.log(`Session ended with an error: ${error}`);
}
```